PDF Tools, a Claude marketplace plugin, offers several narrower ways to access a document in place of what its listing calls "one brittle all-document operation". It uses page-bounded reads that cover specific page ranges, text search that returns page-numbered snippets, renders of whole pages and renders of regions. Its tools include `read_pdf_pages`, `search_pdf_text`, `render_pdf_page` and `render_pdf_region`.